In the survey behind the 2026 State of AI Agents Report, run by Anthropic and the research firm Material, organizations reported time savings across the entire software development lifecycle. The figures were 58% for planning and ideation, 59% for code generation, 59% for documentation, and 59% for code review and testing. Anthropic presented these results on December 9, 2025.